When a skill in Anthropic's Small Business plugin asks for "Mail," either Gmail or Microsoft 365 will do, and when it asks for "a file store," the choices are Google Drive or Microsoft 365. One connection can therefore satisfy both categories. Owners should know that two products do not come registered in the plugin's manifest and have to be added by the owner as custom connectors: Salesforce and Microsoft 365.